**Q: Why would changing tools affect caching in Claude Code at all? And does turning `/advisor` on and off have the same cost?**

Claude Code's prompt cache matches the start of each request exactly, and a change recomputes everything after it. Tool definitions live in the system prompt layer, which comes first in the request. When the set of definitions sent differs from one turn to the next, the cache is invalidated and you get one slower, more expensive turn.

The advisor tool doesn't follow that rule. Its definition is placed after the cache breakpoint, the point up to which the cached prefix extends. You can enable or disable `/advisor` mid-session and the cached prefix stays intact.